The Zoom plugin's Web Component View runbook, published in Anthropic's knowledge-work-plugins repository, gives advice on the order of user interface work in a Zoom Meeting SDK integration. It says to choose the default/full UI first. A custom UI comes later, only after join/start is stable, meaning that joining or starting a meeting works dependably. The advice appears in the runbook's first check, "Confirm Integration Surface".